**I'm new to slash command files. What does the top of `market-trends.md` in Anthropic's research-agent demo look like, and how does my industry get into the prompt?**

In the anthropics/claude-agent-sdk-demos repository, that file starts with frontmatter, a block of settings between two `---` lines, followed by the first line of the prompt:

```markdown
---
description: Research current market trends in a specific industry or domain
argument-hint: "<industry or domain>"
---

Research current market trends in: $ARGUMENTS
```

The frontmatter sets two fields. `description` states what the `/market-trends` command does, and `argument-hint` shows the kind of input expected. Your industry or domain enters through `$ARGUMENTS`, the placeholder at the end of the prompt's opening line.